Inner content or outer wrapper: the spot for a prompt caching marker on tool output differs by language in the Claude SDKs' beta tool runner. In Go and Java only the inner spot is currently available, meaning the content blocks that the tool itself returns. PHP and Ruby reach the wrapper, PHP by constructing the result manually and pushing it with `pushMessages()`, Ruby by altering the last entry of `runner.params[:messages]`. The wrapper is the `tool_result` block, and the marker is `cache_control`.

```go
// Go: on the inner text block
&anthropic.BetaTextBlockParam{
	Text:         longText,
	CacheControl: anthropic.NewBetaCacheControlEphemeralParam(),
}
```

```php
// PHP: a key of the hand-built tool_result array
'cache_control' => ['type' => 'ephemeral'],
```